# Two Ways to Exercise Claude Code Action Changes, Compared

The contributing guide for anthropics/claude-code-action describes running the action, a Claude Code integration for GitHub pull requests and issues, both on GitHub and on a developer's machine. Its prerequisites are the Bun runtime, Docker, act and an Anthropic API key for testing.

| | Real GitHub Actions workflow | Local run with act |
|---|---|---|
| Preparation | Create a test repository | Make sure Docker is running |
| Key step | Use your branch as the action source | Run `act`, which the project's test script installs automatically |
| Where to look for problems | GitHub Actions logs, for runtime issues | Verbose output from the `-v` flag |

**On GitHub.** This is the route the guide gives for testing a modification to the action. The workflow in the test repository refers to your branch in this form:

```yaml
uses: your-username/claude-code-action@your-branch
```

**Locally.** Docker is on the prerequisite list for running GitHub Actions locally, and it must be up before `act` is used. The first command below checks Docker. The second runs act verbosely and passes the API key as a secret:

```bash
docker ps
act push -v --secret ANTHROPIC_API_KEY="$ANTHROPIC_API_KEY"
```

The guide offers one more debugging aid alongside the logs and the verbose flag, which is to use `console.log` in development.